**Design note: refusal recovery for a service with chat and batch traffic on Claude Platform**

This example service uses the Claude API in two ways. It holds live conversations with users, and it submits batches, which are groups of requests whose results are read together. Either kind of request can be refused, and the two paths recover differently.

**Chat path.** The team chose client-side retry, meaning that the service's own code handles the refusal. After detecting one, the service passes the request to a second model. It also records the switch, because this pattern keeps the rest of the conversation on the second model.

**Batch path.** Refusals are found by going through the results of the batch. The service gathers the refused requests into a second batch, and that batch is addressed to another model. For example, if a batch of product-description requests comes back with a few refusals, those few requests make up the follow-up batch.

**Failure path for credit retries.** If the service sends a fallback credit retry, which is a retry carrying a credit token, the API may reject that token. The planned response is to step down through simpler retries. Reviewers should confirm one property of this path in particular: it must not cause server tools to run twice, since avoiding that duplication is a purpose of the step-down approach.

**Common thread.** The chat and batch paths both locate the refusal first and then route the request to a different model. They differ in the unit of retry, which is one request within a conversation for chat and a second batch for batch work.